`roles/claude.viewer`, the read-only predefined IAM role on Claude Models on Google Cloud (Anthropic managed), can list the credentials in a vault. It does so with `GET /v1/vaults/{vault_id}/credentials`, a route authorized by `vaults.get`. This access does not reveal secrets, because Claude Models on Google Cloud (Anthropic managed) never returns the secret fields of a credential.